**Q: When Claude reviews a SaaS contract's limitation of liability with the Commercial Counsel plugin, it just checks the dollar amount against our playbook, right?**

No. The saas-msa-review skill, part of the commercial-legal (Commercial Counsel) plugin in Anthropic's claude-for-legal GitHub repository, says "The cap amount is the least important part of the cap." It treats limitation of liability as a four-step decision procedure instead of a single playbook check. The steps are: whether the cap covers direct damages only or indirect/consequential damages too; the cap base, meaning which fees the cap is measured against; how the cap interacts with carveouts, the claims left uncapped above it; and the team's playbook position on each of those dimensions.